**Everything we run is on AWS. Can I treat Bedrock and Claude Platform on AWS as the same thing when enabling fallback credit?**

Their header choices differ. For fallback credit, the beta Messages API feature that cuts the cost of retrying a refused request on another model, AWS splits in two.

Amazon Bedrock and Amazon Bedrock (bedrock-runtime) match each other, with `fallback-credit-2026-07-01` or `fallback-credit-2026-06-01`.

Claude Platform on AWS follows the Claude API and has four choices: those two, plus `server-side-fallback-2026-07-01` and `server-side-fallback-2026-06-01`.

Either `fallback-credit` header therefore suits all three. Models vary as well: Claude Opus 5.5 is listed on Amazon Bedrock, Claude Opus 5.6 is listed on bedrock-runtime, and Claude Platform on AWS lists both.